**I've got the single-agent-loop-kit support-desk example open and can see the eval files, but what actually runs them, and how do I find out what options it takes?**

The eval runner in Anthropic's single-agent-loop-kit support-desk example is the script `evals/run_eval.py`. To see the options it accepts, pass it the `--help` flag. It lives in the same `evals/` folder as the example's two eval files: `golden.jsonl`, the nineteen end-to-end tasks, and `routing_accuracy.jsonl`, the older check of which subagent was chosen. For the wider procedure of running the kit on this example, the directory also includes `RUNBOOK.md`.